While building a roster export for a retail chain, Lena notices that the string marking the next batch of results looks like encoded text: `cGFnZV90b2tlbl9leGFtcGxlXzE3MzQ1Njc4OTA=`. She considers decoding it and editing the contents to jump ahead.

That shortcut is the thing to avoid. In the Claude API's List Compliance Group Members endpoint, `GET /v1/compliance/groups/{group_id}/members`, the optional `page` query parameter takes a pagination token copied from a previous response's `next_page` field. The token is opaque, meaning that clients should handle it as a plain string and should not parse or interpret it, because its format may change without notice.

Lena's export therefore leaves `page` out of the first request, stores the `next_page` value exactly as it arrives, and sends that value back as `page` to retrieve the following results.